**Q: Our outputs contain timestamps and floating-point totals. How can the Code Modernization plugin compare old and new results without flagging everything?**

Where the legacy code can run, `modernize-verify`, the proof step of this Claude Code plugin, runs old and new code on the same inputs, and a script compares every byte. Two allowances cover your case. Fields that must vary, such as timestamps and generated ids, are masked, meaning they are left out of the comparison. Only such fields are masked, and every masked field is listed in the result. Floating-point output can be compared within a declared tolerance.

If the comparison finds a difference, accepting it is a person's decision, and an accepted difference is recorded along with the reason.